Buyers re-key any figure they cannot trace to where it came from. To prevent that, each row of a bid comparison has to point to the exact file and page, sheet or email behind the bid, for instance `bid_example-finishing_2026-10-22.txt` instead of a loose reference to "the bid files". Claude for Manufacturing's supplier-quote-request skill puts this in a column headed Source, which is required on every table and is not optional.